# Profile: Reid Robinson of Zapier on turning ideas into things

Reid Robinson, Lead Product Manager of AI at Zapier, is the main voice in Anthropic's Claude Enterprise case study on the company. His comments return to one theme: who gets to build, and how quickly an idea can take shape.

He starts from Zapier's history. The company has spent over a decade letting non-technical users automate repetitive tasks with workflows of their own. "Zapier, at its core, is about enabling non-technical people to build things they didn't think possible," Robinson said. He added that Zapier has always had the mentality of helping people become builders.

The theme appears again in what drew him to Claude. The case study names artifacts, along with Claude's features and sophisticated reasoning capabilities, as what set Claude apart for Zapier. Robinson said artifacts were among the first things he had seen that could bring ideas to life "so quickly and simply." Zapier's Design teams put the feature to practical use: they prototype rapidly with Claude artifacts while interviewing customers. Design concepts that would normally need weeks of development are shown in real time, so feedback and iteration happen during the conversation with a potential user.

Looking ahead, Robinson applies the idea to entrepreneurship. He regards AI as a powerful tool for anyone who wants to start a business, saying, "AI makes it much easier to turn ideas into reality." He is excited about AI helping people without technical backgrounds build their own companies and create new things.